**Registering a Mac deployment for brokered sign-in**

Every platform that receives Claude Desktop on 3P with brokered Microsoft Entra ID sign-in needs its own redirect URI in the app registration. Brokered sign-in runs through the operating system's identity broker instead of a browser. For Macs there is no placeholder to fill in, unlike the Windows URI, which includes the client ID. Under **Authentication**, in **Mobile and desktop applications**, the value to enter is `msauth.com.anthropic.claudefordesktop://auth`.